**Briefing: The Canary Data plugin on the Claude marketplace**

Canary Data is an investment research plugin listed on the Claude marketplace at claude.com/marketplace/plugins/canary-data. Its tagline reads "Perform world-class investment analysis", and the page offers an "Add to Claude" link that opens in a new tab.

*Stated purpose.* According to its listing, Canary Data supports two kinds of work inside Claude. The first is generating new investment ideas. The second is performing in-depth analysis of any publicly traded business. The listing says that both draw on proprietary Canary datasets, intelligence and synthesis, meaning material that belongs to Canary.

*Use alongside other integrations.* The listing claims that Canary "plays well with other financial MCPs". MCP stands for Model Context Protocol, and an MCP in this sense is an integration that connects Claude to outside data or tools. The combination, in the listing's words, serves "to make Claude into a world-class investment analyst". That description is the Canary Data listing's own claim about the product, as is the tagline.

*Tools.* One entry appears under the Tools heading of the Canary Data listing:

```
new_accounting_issue
```

The listing gives this tool by name only, with no accompanying description of its inputs or its results.